A live preview on CloudFront follows the agent's commits in riv2025-long-horizon-coding-agent-demo, the archived Anthropic repository whose agent builds apps from GitHub issues. The chain runs from a commit to an automatic push by the post-commit hook, then to the `deploy-preview.yml` workflow, and finally to a CloudFront update. Generated code is not committed on `main`, which the agent clones as its base. It goes to a separate branch that the agent checks out and that `make reset` wipes, named `agent-runtime`.